**Q: How good does an eval have to be? Ours is a quick sanity check that nobody really relies on.**

The standard to aim for is higher than a sanity check. An eval for a Claude app, meaning a set of inputs, a way to run the app on them and a way to grade the outputs, should be one that could be used to make deploy decisions. That is the bar that `/claude-api build-eval`, the eval-building command of the `claude-api` skill, works toward.

To apply it, picture a concrete change, such as adding a new tool to your Claude agent. Ask whether the team would be willing to ship or hold that change based on what the eval reports. If nobody would rely on the result for that call, the eval hasn't yet reached the bar.